**SSH sessions that route through a jump host**

When a Claude Desktop SSH session reaches its target by way of a jump host, an administrator restricting hosts needs patterns that cover both machines. Starting with Claude Desktop v3.1623.0, jump hosts are held to the same requirement as the destination and must match an allowed pattern. The patterns live in managed settings, in the array named `sshHostAllowlist`.